Windsor Web Analytics is the connector included in the Windsor.ai for Web Analytics plugin on the Claude marketplace. According to the plugin's listing, this connector connects to `mcp.windsor.ai`. It appears under "What's included" in the listing for the plugin, which lets users ask Claude about their website and organic search traffic through Windsor.ai.